Claude Platform on AWS offers two views of cost. The Claude Console, accessed through the AWS Console, gives a real-time breakdown, while AWS Cost Explorer shows aggregated CCU (Claude Consumption Units, the $0.01 USD marketplace billing unit). Claude in Microsoft Foundry provides cost visibility through Azure Cost Management, which shows aggregated CCU.